**Q: Output quality shifted last week and I suspect somebody changed our Claude Managed Agents agent. Can PHP show me which versions exist and their dates?**

Yes. Managed Agents (beta) agents are versioned, and the PHP SDK lists the versions through `$client->beta->agents->versions->list()`, which takes the agent's ID. Call `->pagingEachItem()` on the result and loop over it. Every item carries `->version` and `->updatedAt`, so you can compare the dates with the week when the output changed.

```php
$versions = $client->beta->agents->versions->list($agent->id);

foreach ($versions->pagingEachItem() as $v) {
    echo "Version {$v->version}: {$v->updatedAt->format(DateTimeInterface::ATOM)}\n";
}
```

This code targets PHP SDK 1.0.0 or later.